**Comparison: Single-Use Artifacts and AI-Powered Artifacts in Claude**

An artifact is something Claude creates for a user in conversation, such as a tool or a game. When Anthropic wrote about artifacts on June 25, 2025, it said that millions of users had created over half a billion of them since launch, from productivity tools to educational games. The same announcement introduced a way to embed AI capabilities directly into artifacts, along with a dedicated space in the Claude app for viewing them.

Anthropic explained the difference with flashcards.

| | Single-use artifact | AI-powered artifact |
|---|---|---|
| Request to Claude | Create a set of flashcards | Build a flashcard app |
| Topic | One topic | Picked by the app's users |
| Cards | Created by Claude for that request | Generated by the app's own users |
| Result | A single-use artifact | An interactive app to use and share more broadly |

In the left column, the topic is settled when the request is made. In the right column, that choice passes to whoever uses the app, and each person can generate cards on a subject of their own.

The embedding of AI capabilities came with a status label. Anthropic described it as available in beta on June 25, 2025. The figure of over half a billion is Anthropic's count of all artifacts created since launch, as reported on the day the new capability was introduced.